Priya built an MCP server that lets an assistant query her company's shipping data. She published it to the open MCP Registry at registry.modelcontextprotocol.io and added it to the `modelcontextprotocol/servers` repository on GitHub. A week later a colleague searched for it among the connectors in Claude and found nothing.

Nothing was broken. The Anthropic Directory, Anthropic's reviewed list of connectors that Claude users browse and search, is independent of both the MCP Registry and that GitHub repository. Publishing to either one doesn't surface a server in Claude. To appear in Claude products, Priya has to submit her server through Anthropic's directory submission form. Until it is listed, colleagues can still use it as a custom connector, which a user or an organization Owner adds to Claude by entering the server's URL.